**Build log: an async tool agent in PHP**

**Monday.** The order-import agent should use async tools on the Claude Messages API, so that Claude keeps working after we answer the slow import call with `status: "running"`. No beta header is needed for the feature. The tutorial "Build an async tool loop" has its program in Python, TypeScript, C#, Go, Java, PHP, Ruby and Rust. I added `?sdk_languages=php` to the tutorial's URL and pasted the five parts into one file, in order. The other values are `typescript`, `csharp`, `go`, `java`, `ruby` and `rust`.

**Tuesday.** Added our own tools: a quick supplier lookup and the slow import. A failing lookup took the whole loop down. The tutorial's programs leave error handling for your own tools to you. Now a quick tool that fails gets a `failed` result, and so does an import that can't start. The loop carries on either way. The sample Python loop, which is based on the tutorial's program, handles errors like this, and I used it as my model.

**Wednesday.** Product wants the MCP connector. The tutorial's programs and the sample Python loop both lack the cases for requests with server tools. Those cases are needed with server tools, the MCP connector or programmatic tool calling, so I filed a ticket to add them before the connector goes in.

**Thursday.** A note from reading the sample Python loop's display code: it prints `text` blocks and nothing else. Text that arrives as a `thinking` block isn't shown to the user. I need to check what our PHP display does with those blocks.